**My understanding is that once role restriction is on, nobody can use Claude Tag until I grant it, and that a "no" role overrides a "yes" role. Right?**

Both assumptions are wrong. On Enterprise, every built-in role, including User, Owner, and Primary owner, grants the **Claude Tag in Slack** capability automatically. Turning on **Restrict to roles with Claude Tag access** therefore blocks only members on a custom role that doesn't grant the capability.

Conflicts resolve in favor of access. A member who belongs to more than one group keeps Claude Tag if any of their roles grants it. Someone in one group whose role has the capability off and another whose role has it on can still use Claude in Slack.